The Meltwater MCP server is the link between AI tools and workflows on one side and Meltwater's media and social intelligence on the other. It appears on the Claude marketplace under the name Meltwater. The listing states a prerequisite in plain terms: "Requires an active Meltwater subscription." The material it reaches includes news articles and social posts.